**Where do I start if I want a Claude Code mod that enforces our company's rules?**

*I administer Claude Code for my organization and want to write a policy mod. Is there a reference implementation?*

Study `sec-default`. It's the built-in guard that protects what an organization manages from the mods a user installs, and it serves as a model for a mod that enforces policy. The code is public in the `mods` directory of the anthropics/claude-code repository at https://github.com/anthropics/claude-code/tree/main/mods/sec-default, as a complete plugin with its hooks module and tests. Hooks here means the JavaScript or TypeScript handlers Claude Code calls on events.

Its name in `/plugin` is `cc-plugin-sec-default`. Users can't turn it off, and an administrator sets the order in managed settings.